Modern Minimalist, a grayscale theme in Anthropic's theme-factory skill, specifies its typography with two entries. Headers are set in DejaVu Sans Bold, and body text is set in DejaVu Sans. Both choices appear under the Typography heading of the file `skills/theme-factory/themes/modern-minimalist.md` in the anthropics/skills GitHub repository, Anthropic's implementation of skills for Claude.